**`external_keys().validate()` in the Anthropic Rust SDK**

`validate` is a method on the beta accessor `client.beta().organization().external_keys()` in the Anthropic Rust SDK, and it validates one of an organization's external keys. It takes `ExternalKeyValidateParams` and sends a `POST` to `/v1/organizations/external_keys/{external_key_id}/validate`. The awaited return type is `ExternalKeyValidateResponse`, which differs from the `BetaExternalKey` type that `create`, `retrieve` and `update` return on the same accessor.

```text
client.beta().organization().external_keys().validate(ExternalKeyValidateParams)
    POST /v1/organizations/external_keys/{external_key_id}/validate
    -> ExternalKeyValidateResponse
```